**Q: What happens in the inventory planner when an item hasn't sold at all? Wouldn't the "days of stock left" math break?**

It would, so the calculation is skipped. In the inventory-planner skill from Anthropic's small-business plugin, days of cover is stock on hand plus units on order, divided by the daily sales rate, called velocity. Dividing by a velocity of zero gives either an error or an absurd number, and an item that is not selling is not running out anyway.

The skill therefore says that a zero-velocity item has no days of cover. It goes straight to the slow-mover list along with the cash tied up in it. The one exception is an item covered by a season that the owner has named.